**Session thread events in Claude Managed Agents**

Session thread events are the events that belong to one agent's own thread in a Claude Managed Agents multiagent session (beta). They are where you investigate that agent's reasoning and tool calls, and you can read them in two ways: stream them as they happen, or list the past ones. The primary thread, meaning the session-level event stream, is a condensed view of the whole session, and only critical events from other threads are proxied to it. Detailed inspection of a specific agent therefore targets that agent's session thread.